While recording a phone call, a student types that the client "said they need to respond by Friday." A date like that could sit in a call note and never reach the clinic's list of due dates.

The `/client-comms-log` skill in Claude for Law School Clinics, Anthropic's legal-clinic plugin, connects the communications log to two other skills. When a logged communication establishes a deadline, the skill tells Claude to offer this command:

```
/legal-clinic:deadlines --add
```

It is an offer, so the student decides whether to add the Friday date. The second connection concerns passing cases to the next semester's students. When relevant, the skill tells Claude to route to `/legal-clinic:semester-handoff` via `--summary`, the mode that condenses a case's log into one paragraph. Handoff memos read that summary to fill in their communications-history section.